**Q: Which Claude models accept a raw JSON schema for structured outputs? We run a mix of older and newer ones.**

Twenty models support sending a plain JSON schema in `output_config.format` so that the response follows it. Grouped by family, the model IDs are:

- Fable: `claude-fable-5-2`, `claude-fable-5-1`, `claude-fable-5`
- Mythos: `claude-mythos-5-2`, `claude-mythos-5-1`, `claude-mythos-5`, `claude-mythos-preview`
- Opus: `claude-opus-5-6`, `claude-opus-5-5`, `claude-opus-5`, `claude-opus-4-8`, `claude-opus-4-7`, `claude-opus-4-6`, `claude-opus-4-5-20251101`
- Sonnet: `claude-sonnet-5-6`, `claude-sonnet-5-5`, `claude-sonnet-5`, `claude-sonnet-4-6`
- Haiku: `claude-haiku-5-5`, `claude-haiku-4-5-20251001`

Two of these IDs carry a date suffix, `claude-opus-4-5-20251101` and `claude-haiku-4-5-20251001`, while the rest have none. Compare your mix against these exact strings when checking support on Claude Platform.